**`agent/custom_scripts/` layout for Actions**

The `agent/custom_scripts/` directory of the Claude Agent SDK email-agent demo holds the files for Actions, the demo's one-click chat operations. Its `actions/` folder contains the action templates as TypeScript files, `types.ts` contains the shared type definitions, and `.logs/actions/` stores the action execution logs in JSONL format.

```
agent/custom_scripts/
├── actions/
│   ├── archive-old-newsletters.ts
│   └── forward-bugs-to-engineering.ts
├── types.ts
└── .logs/
    └── actions/
```